**Same product manual, new customer question each call. Where should the Claude API cache breakpoint sit?**

Put it on the last block of the manual, as an explicit `cache_control` marker, and leave the question unmarked:

```json
"content": [
  {"type": "text", "text": "<product manual>", "cache_control": {"type": "ephemeral"}},
  {"type": "text", "text": "<this customer's question>"}
]
```

Prompt caching on the Claude API is a prefix match on the exact bytes up to the breakpoint. With the marker at the end of the shared text, every request has an identical prefix to read. Automatic caching, the top-level `cache_control` field, is the wrong choice here because it would place the breakpoint after the question, which is unique to each request, so the entry it writes would never be reused.